**From raw identifiers to a join in the data-consolidate skill**

The data-consolidate skill, part of the Claude for Manufacturing plugin in the anthropics/claude-plugins-official repository, joins a plant's exports and connector data into one dataset. That dataset is built around five anchor entities: part, production work order, sales order, lot and asset. Production work orders are kept apart from maintenance work orders, because two systems use the same word for records that are different things.

Before records can be joined, their keys have to be made comparable. Step 4 of the skill applies a normalization ladder, a series of clean-up rules ("rungs") taken in a fixed order:

1. trim
2. case
3. punctuation
4. leading zeros
5. revision suffix

Comparison happens on the normalized form, but the original value is stored verbatim, and every normalization that fires is logged and can be reported. The file `reference/join-keys.md` holds the ladder, the six keys and their sources of truth.

One case has an extra condition. When a key lacks its part prefix, as with `4471B` set against `PN-4471-B`, the skill handles it under rung 3 only if exactly one part on the `parts` tab matches after its prefix is dropped. The ladder says which prefix it used.

Proposing a fix does not join anything. Rows that a fix would bring together stay unjoined until the user approves, and in the meantime they carry this status:

```
join_status: proposed_normalization
```

Only a yes from the user changes them to `normalized`. The two values are kept separate so that a downstream skill looking at the status alone never mistakes a proposal for a completed join.